**If we disable the Compliance API in Claude for Government, are the existing keys deleted?**

They aren't. With the **Compliance API** setting off, requests to the API are refused, but existing keys stay listed so that you can revoke them. Revoking is a step you take yourself.

The setting sits in the Admin Console category of the admin portal's **Config** page, controls whether the Compliance API is available, and is on by default. Who can flip it is restricted: only tenant administrators can change it, and organization owners see it as read-only. An organization owner who wants it switched needs to go through a tenant administrator.